**Mapping citations back to my database rows**

*Each content block in my custom content document comes from one row of our FAQ table. Will the Claude API re-split or renumber the blocks so that I lose the mapping?*

Your mapping holds. For custom content documents, the API takes the blocks as you provide them and does no additional chunking. A citation then identifies a range of content block indices that corresponds to the original `content` list you sent.

Indices are 0-indexed and the end index is exclusive. If you sent four rows in order, a range from 1 to 3 points to the second and third rows. Keep your row IDs in a list with the same order as the blocks, and the indices work as a direct lookup.